A developer at a hotel group exposed every backend endpoint to the company's agent, and it now often picks the wrong one. Anthropic's October 22, 2026 article on single agent loops says MCP tools fit when an agent must take an action, read live data from a system, or return a result in a fixed shape. It recommends grouping tools by user intent, and against one tool per API. The reason Anthropic gives is that tool choice tends to degrade once the system prompt exceeds 30-50 tool definitions. It also recommends tool search with deferred loading, where the agent sees short descriptions and full definitions load only when needed. For the hotel developer, several endpoints serving one guest request could become a single tool.